A junior engineer is writing a helper that removes a saved credential from one of the company's Claude Tag Bundles. A colleague handed her two identifiers without labels, and she is unsure which goes where in the URL.

The prefixes settle it. The beta Delete Bundle Credential endpoint of the Claude API takes two path parameters, both strings:

- `bundle_id` is the Bundle's identifier and starts with `capp_`.
- `credential_id` is the credential's identifier and starts with `apc_`.

They fill this path:

```
DELETE /v1/organizations/claude_tag/bundles/{bundle_id}/credentials/{credential_id}
```

The `capp_` value therefore follows `/bundles/`, and the `apc_` value follows `/credentials/`. Her helper can check both prefixes before it sends the request. A prefix check does not prove that she has the intended credential, so the full values deserve a second look, because a deletion cannot be undone.